**When Claude retries a network path with a local one**

In Claude Code, you may see Claude attempt a write or command through a UNC share or `/net` automount path, get refused because the session's checkout is on a local disk, and then repeat the operation with a local path. That recovery normally needs no action from you, as the refusal names the form of path to use. A refused command can be recognized by its ending, `re-run the command from its local, plainly-spelled path`. A refused write says `Isolating cannot unblock it.` and opens with `This write was blocked because the path is network-shaped`.